Mutiny's Research Agent and Creative Agent operate in tandem. When a sales rep wants a pitch deck for a specific prospect, the Creative Agent dispatches the Research Agent, which pulls context from CRM data, past call transcripts and previous interactions. The findings return to the Creative Agent's context, where they sit alongside the brand taxonomy, Mutiny's record of the customer's visual identity. The resulting asset is visually on-brand and tailored to that prospect's specific priorities.